"What open pull requests are there across all my repositories?" A chat app that lets Claude answer questions like this about a user's GitHub data needs tools, meaning functions Claude can call. Built by hand, that comes to one tool per supported GitHub operation: `get_repos`, `search_issues` and so on, every one with a schema and a function written by the developer. This is the situation when the app does not use the Model Context Protocol (MCP).